On a laptop, the developer of a conference-agenda planner tests against Claude on Microsoft Foundry with an API key. The deployed Ruby app is supposed to sign in with Microsoft Entra ID, and the developer wonders whether that takes a second library.

One class covers both: `Anthropic::FoundryClient`, included in the Anthropic Ruby SDK's main `anthropic` gem. Its constructor takes `resource:` together with a credential. For key-based access the credential is `api_key:`:

```ruby
anthropic = Anthropic::FoundryClient.new(
  resource: "your-resource",
  api_key: "your-api-key"
)
```

For Microsoft Entra ID, `azure_ad_token_provider:` takes the place of `api_key:`, and `resource:` stays.

The resource and key can also come from the environment. Setting `ANTHROPIC_FOUNDRY_RESOURCE` and `ANTHROPIC_FOUNDRY_API_KEY` is the alternative to passing those two constructor arguments, which suits the laptop setup.